**Q: We're a Terraform shop, not CloudFormation. For the EFS bucket on S3, is there a Terraform option, and will it show the conditions on each role or just a summary?**

There is, and it shows everything. When you set up customer-owned storage on Amazon S3 for Enterprise Frontier Safeguards (EFS, in beta), the **Create in AWS** step gives you a CloudFormation template or a Terraform file. The file contains the full policy of each role, with every action and every condition, so you can read exactly what the roles that give Anthropic access to your bucket are allowed to do.

Review it before you run it. Only one value in the file is yours to set: `review_expiry_days` in Terraform, called `ReviewExpiryDays` in CloudFormation.